**Landing straight on a rendered widget**

Ravi, a QA engineer, checks a weather widget after every build. Each time he connects, finds the tool, types a city and runs it, and he wants one link that does all of it.

The widget is an MCP App (a tool that carries UI), and a deep link to the MCP Inspector web client can land on it already rendered. Three parameters extend the connecting link:

```
http://127.0.0.1:6274/?serverUrl=<url>&autoConnect=<token>&openApp=<toolName>&appArgs=<base64url(JSON)>&autoOpen=<token>
```

`openApp` names the tool. `appArgs` supplies its arguments as base64url-encoded JSON, merged over the tool's schema defaults, so Ravi encodes only the values he wants to set. `autoOpen` fires the tool call automatically. Because it fires a call, `autoOpen` carries the same mandatory gate as `autoConnect`: its value must equal the Inspector's per-launch session token.